**Q: We run one Claude Enterprise MCP tunnel from a few places: two Helm releases in the same cluster, a Docker Compose host with an added second host, and an old Compose install that's stopped. After revoking the setup token, which CA fingerprints do I collect?**

Collect one from every install, including the stopped one and both releases that share the cluster. For Helm, use each install's own name and cluster context. For Docker Compose, work from each install's own deployment directory. The added host uses its first host's certificate authority (CA), so it contributes no separate CA.

An Owner then compares your fingerprints with **Certificates** on the tunnel's page in claude.ai. If your network has a forward proxy, don't expect its CA to appear among them.